For years, Ruth has written a weekly newsletter about her town's allotment gardens. Some issues are plainly written, yet readers reply, swap seeds, and greet her at the market as if she were a friend. She wants a way to describe this part of the newsletter's worth before she changes how she writes it.

Human Connection is the term she needs. It is one of three dimensions in the Creative Value Lens, an analytical tool from Claude Academy's AI Fluency for Creative Work course. Connection, as it is called for short, is the relationship the work facilitates. It sits beside Creative Expression, the experience the work produces, and Distinctiveness, what makes the work unlike any other. To apply it, Ruth takes a single issue and asks what relationship that issue made possible, then rates it on Connection separately from the other two dimensions.